**Stating your intent for the `auto` tool permission in Claude Managed Agents**

*"With `auto`, the server rules on tool calls for me. Where should I write down what I actually want so it's recognized as coming from me?"*

On the primary thread, in one of two places. In a Claude Managed Agents (beta) multiagent session, your intent under `auto` comes from the text of your `user.message` events and from the description in a `user.define_outcome` event. If you want the agents to rename files in the shared filesystem, say so in one of those.

Everything else in the session falls outside your intent, including the contents of subagent threads. That does not make it invisible: the server can still read other session text, and that text can influence a decision, even toward allowing a call.